**Timeline: two runs of one Cowork scheduled task, seen through the Compliance API**

Suppose a user in a Claude Enterprise organization creates a scheduled task in Cowork that runs in the cloud. The Compliance API shows such runs as remote sessions in `GET /v1/compliance/apps/sessions/remote` (coverage of some products is in beta).

**June 28, first run.** The run opens a new session. The relevant fields of its record read:

```json
{
  "id": "cse_01TkNpRsUvWxYzAbCdEfGhJ4",
  "user": {
    "id": "user_01WxYzAbCdEfGhJkMnPqRsTu",
    "email_address": "user@example.com"
  },
  "agent_id": null,
  "started_by_user": null,
  "created_at": "2026-06-28T09:15:22Z",
  "product_surface": "cowork_remote",
  "scheduled_task_id": "trig_01HnRsTuVwXyZaBcDeFgHjK7"
}
```

The session takes its owner from the task, so `user` names the task's creator and the two agent-related fields are `null`. The `trig_` value identifies the task whose run started the session.

**July 5, second run.** A run can start a fresh session or continue one that exists. If this one continues the June session, `created_at` still says June 28, and `scheduled_task_id` keeps its earlier value.

**Later, someone searches for the task's sessions.** The list has no `scheduled_task_id` filter. It can be narrowed by `organization_ids[]` (up to 500 values), by `user_ids[]` (1–10 values, which excludes agent-owned sessions), and by `created_at` bounds. The practical route is to pass the creator's ID in `user_ids[]` and compare `scheduled_task_id` in client code.

That comparison can be incomplete. A `null` value says that no task is recorded, and the task may still have started or run in such a session. The `trig_` ID may also point to a task that is gone, and no session field supplies the task's name or schedule.